# Connections in Claude Tag

Claude Tag, which is Claude in Slack, draws on connections for some of its work. The term means a tool that an admin linked for a particular channel. Each one adds a category of work to what Claude can do there.

Six categories exist. Knowledge and docs covers tools such as Google Drive, Notion and Confluence. Issue tracking includes Linear, Jira and Asana. BigQuery and Snowflake are examples of the data warehouse category, while Salesforce, HubSpot and Gong belong to go-to-market. Monitoring takes in Datadog, Sentry and PagerDuty, and the code category is GitHub.

The knowledge and docs category shows how one connection can serve more than one job. Once Google Drive, Notion or Confluence is linked, anyone in the channel can have Claude look up a policy, a runbook or a prior decision, and the reply cites where the answer came from. The same link lets ops staff, compliance staff or anyone else who reviews against criteria have Claude check documents against a checklist or policy. Claude posts its findings item by item.

Data questions show that the need for a connection can depend on where the numbers live. For analysts and data-adjacent teams, Claude runs warehouse queries and returns charts, and that requires BigQuery, Snowflake or Redshift. A chart built purely from Slack history requires no connection.

A channel member who is unsure what has been linked can ask directly:

```
@Claude what can you access from this channel?
```

If the work calls for a connection that the channel lacks, an admin is able to add it.